Task tracking in Claude Code comes in two forms. One is a set of four Task tools: `TaskCreate`, `TaskGet`, `TaskUpdate`, and `TaskList`. The other is a single tool that replaces those four once you set `CLAUDE_CODE_ENABLE_TASKS=0`, and its name is `TodoWrite`. Outside background and cloud sessions, models later than Opus 4.7, Sonnet 4.6, and Haiku 4.5 have task-tracking tools only after you opt in.